**I'm not aware of any health data in our current org, so can I answer No to the PHI question and move on with EFS? We have a BAA and Legacy ZDR.**

Don't answer **No** for that organization. With both a Business Associate Agreement (BAA) and Legacy Zero Data Retention (ZDR), your current organization might already hold protected health information (PHI), so the no-PHI record has to stay off it. That record is what Anthropic keeps when you confirm in the Verification Portal that an organization doesn't process PHI.

Avoid two other actions as well: linking the current organization from another organization, and requesting the record. Enterprise Frontier Safeguards (EFS, in beta on Claude Platform) belongs in a new organization, which you discuss with your Anthropic account team before accepting the terms.